For a borderline content decision, Mateo, a product manager at a publishing startup, would like several people to weigh in rather than one. He has also wondered about getting a named specialist's sign-off. Are those options on sale?

On Countersignatory, the Claude marketplace plugin for buying human judgments, they are not yet live. The markets in that state are Consensus of 3 or 5, named-expert Countersign, and notarisation. They can be quoted but not bought, so Mateo can see a price without being able to purchase. To signal that he wants one, he can use the `countersignatory_register_interest` tool, which records demand for these markets. What can be bought today is Check (`check.general`), answered by one screened human.